# How to fetch one day of artifact activity with curl

This procedure retrieves an organization's artifact-creation activity for a single day, broken out by MIME type, from the Claude API's beta Get Artifact Activity endpoint.

**Step 1: use a key with the right scope.** The endpoint requires an API key that has the `read:analytics` scope. Store it in the `ANTHROPIC_API_KEY` environment variable so that the command below can read it.

**Step 2: pick the day.** The `date` query parameter is required. Write it as YYYY-MM-DD and remember that it denotes a UTC date, not a local one. The earliest day that can be requested is 2026-01-01.

**Step 3: send the request.** This call asks for 1 September 2026:

```bash
curl -G https://api.anthropic.com/v1/organizations/analytics/artifacts \
    -H 'anthropic-version: 2026-10-21' \
    -H "Authorization: Bearer $ANTHROPIC_API_KEY" \
    -d 'date=2026-09-01'
```

The `-G` flag makes curl send a GET request with the `-d` value in the query string. The key travels as a bearer token in the `Authorization` header. The `anthropic-version` header appears in the command, but this endpoint treats it as optional.

**Step 4: allow for the delay.** A day's data typically becomes available after a 1-day lag, and the lag varies by query. When the requested date is too recent, the error names the latest day that is available, so the request can be repeated with that date.

**Step 5: treat fresh numbers as provisional.** Figures for a day may be revised by a few percent over the following days. Fetch the same date again later if a report needs the revised values.